# Questions and answers on Zoom division and group scopes

**Where do divisions and groups sit among Zoom's granular OAuth scopes?**
The granular scopes reference in the partner-built Zoom plugin (anthropics/knowledge-work-plugins repository) maps Zoom API endpoints to scope strings. It files both under the Zoom User product, which has three sets of endpoints: Divisions, prefixed `division:`; Groups, prefixed `group:`; and Users, prefixed `user:`.

**Which scopes create a division and a group?**
A division is created with `division:write:division:admin`. A group is created with `group:write:group:admin` or `group:write:group:master`.

**How are they read?**
Getting one division uses `division:read:division:admin`, and listing divisions uses `division:read:list_divisions:admin`. For groups, the base scopes are `group:read:group` for a single group and `group:read:list_groups` for the list, each followed by `:admin` or `:master`.

**What covers updates and deletion?**
Divisions use `division:update:division:admin` and `division:delete:division:admin`. Groups use `group:update:group` and `group:delete:group`, again with an `:admin` or `:master` suffix.

**Is a `:master` or unsuffixed scope listed for any division endpoint?**
No. All seven Divisions endpoints in the reference list a single `:admin` scope, whereas each of the five core group operations (create, get, list, update and delete) lists both `:admin` and `:master`.

**Which scopes deal with division members?**
"List division members" uses `division:read:member:admin`. "Assign a division" uses `division:write:member:admin`, so its scope names the member resource even though the endpoint title names the division.